A logistics team runs two programs against the same HTTP-based Model Context Protocol (MCP) server. One is a chat tool that dispatchers sign in to. The other is a nightly job that authenticates as itself, with nobody watching. Both sometimes hit "not enough permission" errors, and Tomasz wonders whether they need the same recovery logic.

They do not. The MCP authorization specification (version 2026-07-28) defines step-up authorization, in which a client requests a new access token with more scopes after a scope-related error such as `insufficient_scope`. The expectation depends on whom the client represents. A client acting on behalf of a user, like the dispatchers' tool, SHOULD attempt the step-up flow. A client acting on its own behalf, known as a `client_credentials` client, MAY attempt step-up or MAY abort the request immediately. Tomasz can therefore add step-up to the chat tool and let the nightly job stop at once.